While debugging a wholesale packaging portal, an engineer inspects the outgoing request to the Claude API. His order schema says the quantity field has `minimum: 100`, yet the request shows an ordinary integer with no lower bound. He suspects a bug.

This is the expected behavior of most SDK helpers for structured outputs, the Claude Platform feature for getting JSON that follows a schema. `minimum` is an unsupported constraint, so the helper sends a simplified schema. The field becomes a plain integer, and the SDK adds the text `{minimum: 100}` to the field's description. The limit reaches Claude as descriptive text and is no longer a schema keyword.

To confirm it, he can look at the quantity field's description in the sent schema. If his helper validates responses, it still checks the returned quantity against `minimum: 100` in his code. The Java SDK works differently and doesn't transform schemas.